Anthropic's safeguards are built to match what each model can do. The Help Center article on Claude Sonnet 5.6 and Sonnet 5.5 covers those two models. Claude Opus models have their own article, "Why Claude switched models in your conversation with Opus models", and Claude Fable models are covered in "Why Claude switched models in your conversation with Fable models".